Responses that are accurate, context-aware and grounded in approved content and tools are the stated goal of one connector in the Claude marketplace. Its listing says that Claude can generate such responses because the connector supplies scoped access to Seismic together with secure authentication. The connector described this way is the Seismic MCP Connector for Claude, which appears in the marketplace under the short name Seismic.